The clinical-trial-protocol-skill, published in Anthropic's anthropics/life-sciences GitHub repository, generates clinical trial protocols for medical devices or drugs and has FDA database access built in. That access exists for research into FDA regulatory pathways. During Step 1, the step that researches similar protocols, the skill draws on six FDA device and drug databases: 510(k), PMA, De Novo, Drugs@FDA, Orange Book and Purple Book. Each is reached through a direct FDA database URL, and the skill does not use generic web searches for this research.